**`ToolError`: raised in Python, thrown in TypeScript**

`ToolError` rejects a call that a computer toolset driver (your class that controls the desktop) cannot carry out. The toolset is in beta in both Claude SDKs, and only the syntax and import path differ:

```python
from anthropic.tools import ToolError
raise ToolError(f"[{x}, {y}] is outside the {width}x{height} screenshot")
```

```typescript
import { ToolError } from "@anthropic-ai/sdk/helpers/beta/toolsets";
throw new ToolError(`[${x}, ${y}] is outside the ${width}x${height} screenshot`);
```

The message goes to Claude, which can then send a corrected call. Don't count on the SDK to check input first; the driver should inspect each field that it uses.